A team that reaches Claude through Microsoft Foundry, Amazon Bedrock, Amazon Bedrock (bedrock-runtime), Claude Platform on AWS, Claude Models on Google Cloud in either its Anthropic managed or its Google managed form, or the Claude API can stream a summary of Claude's reasoning ahead of the answer. Each of these platforms offers streaming thinking summaries as a stable feature.